AccuWeather® is listed in the Claude marketplace as a plugin that can be added to Claude. The listing sums it up with the tagline "Hyper-local forecasts & alerts" and offers an "Add to Claude" option. According to that listing, AccuWeather® provides hyper-local weather forecasts that come with real-time alerts and detailed updates.